An engineer complains that he asked for the Developer role in his company's Claude organization and nothing seemed to happen. The administrator cannot recall whether a colleague turned it down.

The Claude Compliance API feed at `GET /v1/compliance/activities` shows both ends. `admin_request_created` records a request made by an organization member: a seat upgrade, role upgrade, limit increase, request to join the organization, or end-user invite. `admin_request_resolved` records that the request was approved or dismissed, and it is recorded even when the decision changed nothing else about the member, so a dismissal leaves a trace. Requests to enable an MCP connector have their own type: `admin_connector_request_resolved` records an admin approving or dismissing pending member requests. The administrator passes the types she needs in `activity_types[]`.